A 400 error when retrieving a known Agent Skill by ID, combined with its absence from Skill lists, has a specific explanation on the Claude API after migrating off `skills-2025-10-02`. If all of that Skill's versions were deleted under the beta, there is no current version for the API to return. The owner has two options. Uploading a version makes the Skill retrievable and listed again, and deleting it still works if it is unwanted. The request that fails until an upload happens is `GET /v1/skills/{skill_id}`.